**`response.model` under server-side fallback**

`response.model` is how Python SDK code reads the `model` field of a Claude Messages API response. With server-side fallback (beta), where the API reruns a refused request on another model, the field holds the ID of the model that answered.

```python
response = client.beta.messages.create(
    model="claude-opus-5-6",
    max_tokens=1024,
    fallbacks="default",
    messages=[{"role": "user", "content": "How do I prevent buffer overflows in C?"}],
    betas=["server-side-fallback-2026-07-01"],
)
print(response.model)
```

The printed ID can be something other than `claude-opus-5-6`, the model that this request asked for.